Two members of a poetry collective are arguing over whether a colleague "used AI". One treats it as a yes-or-no matter. The other senses that there are several different situations hiding inside the phrase but can't name them.

The Claude Academy course "AI Fluency for creative work" names five outcomes that a decision about Delegation, the AI Fluency competency used to work out when and how to apply AI, commonly reaches. One line divides them: whether AI-generated material appears in the final work that the audience encounters. No AI, Consultant and Tool Builder fall on one side. Co-Creator and Medium fall on the other. The poets can begin by asking whether readers meet any AI-generated material in the finished poems, and the course teaches them to distinguish all five outcomes.